A vendor contract ended, and Hamid, a site reliability engineer, needs his Rust maintenance tool to look up one specific credential, edit it if it is still wanted, or remove it if not.

With the Anthropic Rust SDK, he uses the beta accessor `client.beta().organization().claude_tag().bundles().credentials()`. A single credential of a Claude Tag bundle lives at `/v1/organizations/claude_tag/bundles/{bundle_id}/credentials/{credential_id}`, so two IDs identify it: the bundle's and the credential's. Three methods act on that path. `retrieve(CredentialRetrieveParams)` is a `GET` and `update(CredentialUpdateParams)` is a `POST`, and both return `BetaClaudeTagBundleCredential`. `delete(CredentialDeleteParams)` is a `DELETE` and returns a different type, `BetaClaudeTagDeletedBundleCredential`.

```rust
// params is a CredentialDeleteParams
let deleted = client
    .beta()
    .organization()
    .claude_tag()
    .bundles()
    .credentials()
    .delete(params)
    .await;
```

His removal branch must handle the deleted type separately from the other two results.